**How do I find the server Deployment's name for a Kubernetes rollback?**

*I'm rolling back self-hosted Claude Managed Agents and the commands use `$server`. I have no idea what ours is called.*

Look it up by label. This command queries the `cma-server` namespace for the Deployment labeled `anthropic.com/role=server`, stores its name in a shell variable, and prints it:

```bash
server=$(kubectl -n cma-server get deployment -l anthropic.com/role=server -o jsonpath='{.items[*].metadata.name}')
echo "$server"
```

Should nothing be printed, confirm that `kubectl` is pointed at the correct cluster before going further. Later steps of the redeploy use the variable to scale the servers down (`deployment/$server`) and to read the migration log (`job/$server-migrate`).